Why does a second verification run ask for a proof instead of just downloading the newest log state? After run one, the verifier holds a tree size of its own, and it requests a consistency proof starting from that size. Going to the checkpoint endpoint for the latest state is a step of the initial run alone. This is how Anthropic's Access Transparency transparency log (beta, via the Compliance API) is checked: served data has to verify against two customer-held values, namely the origin derived from the organization UUID and the checkpoint saved on the previous run.